Look at the proportions of your Claude API traffic. If each request carries a few words from the user, such as "Summarize the key points", on top of about 50KB of `system` text that stays identical from request to request, most of the input is repetition. The strategy that reduces the price of that shared context, beginning with the second request, is prompt caching. The TypeScript SDK enables it through `cache_control`.

```typescript
const response = await client.messages.create({
  model: "claude-opus-5-6",
  max_tokens: 16000,
  cache_control: { type: "ephemeral" },
  system: largeDocumentText, // same text on every request
  messages: [{ role: "user", content: "Summarize the key points" }],
});
```